**Q: Does "strict" on a Claude tool make the model more cautious about calling it? That's how I read the name.**

The name refers to something else. Strict tool use in the Claude API enforces JSON Schema compliance on tool inputs, which are the arguments that Claude fills in when it calls one of your tools. With `strict: true` on a tool definition, the parameters are validated against the tool's `input_schema`, so the function you run receives arguments of the correct type. A parameter declared as an integer arrives as `2`, not as the string `"2"`. This holds on supported models such as `claude-opus-5-6` and `claude-sonnet-5-6`, and the guarantee applies when the response's stop reason is `tool_use`. The feature concerns the shape and types of the arguments.